**Questions and answers: reading the transcript in Claude for Foundation Models**

These answers apply to the beta Swift package that serves Claude through Apple's `LanguageModelSession` on the OS 27 betas. Server-side tools here means web search, web fetch and code execution run by Anthropic.

*Why does a response entry contain empty segments?* When server-side tools are in use, an empty segment marks the spot where the model searched, fetched or ran code. Segments follow the order of production, so text and tool calls interleave correctly. `claudeServerToolActivity(for:)` tells you which activity a segment stands for:

```swift
for case .response(let entry) in session.transcript {
  for segment in entry.segments {
    if let activity = entry.claudeServerToolActivity(for: segment) {
      if case .webSearch(let search) = activity.content { print(search.query) }
    } else if case .text(let text) = segment {
      print(text.content)
    }
  }
}
```

*When is `outcome` available?* The call shows up immediately after the model issues it. Its `outcome` follows once the result arrives within the same response.

*What if the result comes in a later response?* That occurs when the model calls one of your tools alongside the search. Use `session.transcript.claudeServerToolActivities`, which enumerates all round-trips in the conversation and matches late results to their calls.

*Can I show searches before the answer finishes?* Yes. Iterate `session.streamResponse(to: prompt)`, and for each snapshot loop with `for case .response(let entry) in snapshot.transcriptEntries`, examining `entry.segments` exactly as above.

*What is the `claude.content` metadata key?* It is a reserved key on transcript entries that holds what the API needs returned on subsequent turns: citations, search results, thinking signatures, and a search left running when the model called one of your tools. The package resends this automatically, even from a persisted `Transcript`. Treat the value as opaque.